`### Source clocks`, the timekeeping table in the Claude for Manufacturing config profile, follows the rule "One row per source, always." Even a data source nobody has asked about yet appears alone, marked "not checked":

```markdown
| Quality export | America/New_York | no, naive | not checked | — |
| Planning export | America/New_York | no, naive | not checked | — |
```

Rows are never shared, because one folder can hold an export at `-04:00` and another at `+00:00`, and merging them would conceal the difference. Any non-zero skew is left in the table as a finding and is not corrected away.